**Q: I thought Anthropic pulled Haiku 4.5 from the Claude apps overnight with no notice. Was there any announcement at all?**

There was, two weeks ahead. Anthropic announced the change on October 15, 2026, and the removal of Claude Haiku 4.5 from the model selector took effect on October 29, 2026. The first date marks the announcement, and the second is the day the model stopped being selectable.

The removal also didn't reach every user. It applied to the Free, Pro, and Max plans in chat, Claude Cowork, and Claude Design, including Claude Desktop and Claude Mobile, with Claude Haiku 5.5 as the replacement. Claude Code, Team and Enterprise plans, and Claude Platform (API) kept Haiku 4.5.